**Moving files between a session and managed MCP servers**

In a third-party (3P) deployment of Claude Desktop, Claude can pass a session's files to the `http` servers listed in `managedMcpServers` and keep the files they send back, but only after an administrator enables it. The feature doesn't work in SSH or WSL sessions. Each switch applies to all those servers at once, which makes trust in every server a precondition. The switches, introduced off by default in v19.28495.1 on 2026-12-15, are `mcpFileUploadsEnabled` and `mcpFileDownloadsEnabled`.